`TxnID` is the transaction id in a QuickBooks export, and the month-end-prep skill in Anthropic's small-business plugin uses it as the first step of a duplicate check. The skill tells Claude to group rows by the ledger's transaction id before flagging anything as a duplicate, and then to compare only transactions whose IDs are distinct. Rows that share an ID are splits of one transaction.